# How to Turn Competitor Gaps into a Content Plan with `/seo-audit`

The `/seo-audit` skill in Anthropic's marketing plugin (GitHub repository anthropics/knowledge-work-plugins) links competitor research to content recommendations.

1. **Run the audit.** Invoke `/seo-audit` with your domain. A full site audit is the default. You may name competitors; if you do not and the audit type requires competitor data, the skill has Claude use web search to identify 2-3 likely ones.

2. **Study the comparison.** Keyword gaps are terms a competitor ranks for and you do not. The same step covers keyword overlap, domain authority signals (backlink profiles, referring domains, content depth), content depth (average length, breadth of topics, publishing frequency), backlink profile observations, ownership of search result features, and technical advantages in site speed, mobile experience, and structured data.

3. **Scan the keyword table.** It holds 15-25 opportunities ordered by opportunity score, a high, medium, or low rating that combines search demand, difficulty, and relevance to your business. Each keyword also shows estimated difficulty, current ranking, intent, and a recommended content type.

4. **Pick from the content gap recommendations.** Every gap has a target topic or keyword, a reason it matters (search demand, competitor coverage, funnel stage), a format such as a blog post, landing page, guide, or comparison page, a priority, and an effort level: quick win (1-2 hours), moderate (half day), or substantial (multi-day).

5. **Choose a follow-up.** The skill tells Claude to offer content briefs for the top keyword opportunities, optimized title tags and meta descriptions, a content calendar based on the gap analysis, a deeper look at any section, or the same analysis for another competitor or domain.